An organization with HIPAA readiness enabled has no access to async tools, the Claude Messages API feature that lets an application answer a slow tool call right away and deliver the outcome later. For such an organization, the API returns a 400 error when a request contains any one of three things: the wait tool (`"type": "wait_20261101"`), a running result (a `tool_result` block with `status: "running"`), or a late result (any later `tool_result` for a call that already has its first one). Declaring the wait tool in `tools` is enough to cause the error.